# Readable and redacted advice in Claude Managed Agents

In Claude Managed Agents (beta header `managed-agents-2026-04-01`), an advisor is a second, more capable model named in an agent's `multiagent` roster. The working model, which runs the session's primary thread, can consult it in the middle of a turn. The platform shows the advisor the conversation so far, runs the consultation as a short-lived thread, and returns the guidance to the working model.

Two parties could read that guidance: the working model and the developer watching the event stream. Their access differs.

The developer's access is a property of the advisor model. Anthropic sets it through the same policy that governs the advisor tool in the Messages API. For some models the policy lets the advice through as text. For a model whose output the policy withholds, the event that delivers the advice holds placeholder blocks where the text would be:

```json
[{"type": "redacted"}]
```

Opening the advisor's thread offers no way around this, because that thread's own `agent.message` events contain placeholders as well.

The working model's access does not vary. It reads the complete advice whether or not the developer's copy is redacted. If an agent drafting a refunds API consults its advisor about idempotency, the design benefits from the consultation in both cases. Redaction alters what an observer sees and leaves what the agent uses untouched.

One limit applies under both policies: delivery covers only the advisor's final text. The reasoning that the advisor did to reach that text is never delivered, even when the model's output is fully readable.